The current setup file for Enterprise Frontier Safeguards (beta) customer-owned storage on Amazon S3 creates seven IAM roles. It comes from the Claude Console's **Connect storage** dialog, and it's the only file to run for a new bucket. An earlier file created roles with fixed names, such as `anthropic-efs-ingest`. If a setup of that kind passed **Test setup**, the dialog's check, leave it and its storage destination as they are. Applying a seven-role file in its Terraform folder deletes the fixed-name roles and cuts off Anthropic's access.